**Q: Middle school social studies in `k12-lesson-plan-creation`: how independent are students expected to be?**

Fairly independent. In grades 6–8, Anthropic's `k12-lesson-plan-creation` skill delivers background knowledge as assigned reading or lecture notes, and students should be able to read and annotate it on their own. The primary sources are more complex than in the younger bands: letters, speeches, political cartoons and data. Students are expected to do basic sourcing without help. They answer the analysis questions in writing. On vocabulary, the skill emphasizes disciplinary terms for this band, and its examples are "corroborate," "perspective" and "contextualize."